Claude Sonnet 5.5 accepts `thinking: {type: "between_tools"}`, which turns off up-front thinking, and rejects `thinking: {type: "disabled"}`, which turns thinking off, with a 400 error. The Claude Models API reports these values in the model's `capabilities` object:

```
thinking.types.between_tools.supported   true
thinking.types.disabled.supported        false
```

The `true` value doesn't guarantee acceptance of every `"between_tools"` request. The API can still reject one for another reason, such as a disallowed effort level.